Effort takes one of five levels on Claude Fable 5.2: `low`, `medium`, `high`, `xhigh`, or `max`. It is the control for how deeply the model thinks. The `thinking` parameter in the Messages API doesn't play that role on this model, since adaptive thinking is always on. Either leave `thinking` out of the request or send the adaptive type:

```json
{"thinking": {"type": "adaptive"}}
```